**Time to a live agent for Tribe AI's customers?**

About one month, down from six. Anthropic's customer case study on Tribe AI reported that figure as the time it took to get a production agent running in a customer's own environment. Tribe AI is a startup that uses Claude and builds AI products and agents for some of the world's largest companies, in regulated industries like financial services, healthcare, legal and insurance. The one-month number was one of two headline results in the case study. The other was that a new Tribe engineer shipped a first code change in under five days, down from months.